Managed `sandbox` settings in Claude Code that hold an invalid value are no longer ignored. The Claude Code 2.1.345 changelog records this as a breaking change that has been in effect since 2.1.283. Such a value can restrict commands or stop startup. Most of these invalid values, though not necessarily all, are listed by this command:

```bash
claude doctor
```